An e-learning company prototyped its grading assistant on the Claude API with Claude Opus 5.6, showing teachers a status line while the agent opens each submission. Production will run on Amazon Bedrock, and the developer assumes that the same model will carry over.

The status line relies on progress updates, short notes between tool calls that appear when `thinking.display` is `"updates"` and the request sends the `thinking-display-updates-2026-08-18` beta. On Amazon Bedrock, as distinct from Amazon Bedrock (bedrock-runtime), the Messages API beta covers five models: Claude Fable 5.1, Claude Mythos 5.1, Claude Fable 5, Claude Opus 5.5 and Claude Sonnet 5.5. Claude Opus 5.6 is absent from that list.

To keep the status line, the team can choose one of the five, such as Claude Opus 5.5. Alternatively, bedrock-runtime lists Claude Opus 5.6, with the beta sent in the request body's `anthropic_beta` array.